Data retention, encryption and region for a sandbox call can be governed by another organization's settings, with the agent's budget, approvals and tool settings not applying at all. This happens in Claude Managed Agents (beta) when the call uses credentials from an organization you have allowed in your sandboxes. Malicious code could use that path to send your data there. The bar for the trusted organizations list is therefore trust with the entire contents of your sandboxes.